The `completed` field in the Activity Feed flags partial sign-outs in Claude Enterprise. If a beta Admin API request to sign a member out everywhere stops partway, the feed shows it with `completed` set to `false`. The Activity Feed is available to organizations that have the Compliance API. The audit log gets no entry for such a request, because it records only sign-outs that complete.